# Claude Opus 4.1 and Claude Opus 4.5: neighbors with different caching behavior

Two adjacent Opus versions illustrate how prompt caching, the reuse of a stored prompt prefix, depends on the model when thinking is on.

They share a basic rule. A thinking block, which holds Claude's reasoning, can't be cached directly with `cache_control`. It reaches the cache only as part of a previous assistant turn, stored with the content around it, and it counts as input tokens when read from there.

The versions part ways when a request with thinking receives something other than a tool result, such as a new user question. Claude Opus 4.5 is the first Opus model to preserve thinking blocks by default, so its messages cache stays valid. Later Opus models, Claude Sonnet 4.6 and later Sonnet models, Claude Haiku 5.5, and every Claude Fable and Claude Mythos model do likewise. Claude Opus 4.1 falls outside that group: all previously cached thinking blocks are stripped from context, and messages following them leave the cache. On neither model are the tools or system caches invalidated by this event.

The minimum cacheable prompt length favors the older model. Claude Opus 4.1 caches from 1,024 tokens, whereas Claude Opus 4.5 requires 4,096, the highest minimum, shared with Claude Opus 4.6 and Claude Haiku 4.5.

Availability limits how far the comparison matters. Claude Opus 4.1 is retired on Anthropic-operated platforms, including the Claude API, and Claude Opus 4.5 is deprecated on them. Amazon Bedrock and Claude Models on Google Cloud (Google managed) decide their own retirement schedules, so a team on either one should check that platform's schedule.